Reading the health output of his company's Claude Code autoscaler, Jonas notices two fields about source control that are both `null`. His team uses GitHub Enterprise Server, so he wonders whether something is broken.

Nothing is. The orchestrator starts runners as sessions queue in a Claude Code self-hosted environment, a public beta on Team and Enterprise plans. Its `/healthz` fields `scm_connector_connected` and `scm_connector` describe the SCM connector, a WebSocket connection designed to let hosted pre-session flows reach an internal GitHub Enterprise Server host. With the connector configured, `scm_connector` is an object holding `connected`, `last_connected_at`, `last_error`, `reconnects`, and `requests_forwarded`. Without `--scm-connector-host`, both fields are `null`. The connector isn't available, so Jonas should leave its flags unset. Setting the host only makes the orchestrator retry a connection that doesn't open.